**`clientId` and first sign-in to Claude Desktop's local GitHub connector**

A `clientId` in the `managedMcpServers` entry for the local GitHub connector, the github-mcp-server copy built into Claude Desktop on third-party inference, makes users sign in through GitHub's OAuth device flow. The first time a user opens the connector, Claude Desktop displays a short code and opens GitHub's device-authorization page in the system browser. The user enters the code there, reviews the requested access, and approves it.

```json
{
  "name": "GitHub",
  "server": "github",
  "clientId": "YOUR_APP_CLIENT_ID"
}
```

The value is the client ID of a registered GitHub OAuth app or GitHub App.